Trying the redesigned chat panel and sessions list in the Claude Code extension for VS Code takes two steps. First, open the User tab of VS Code settings and check the option for the redesign. Second, reload the window. One setting handles both switching the redesign on and switching it off. That setting is labeled New Look, and its identifier is:

```
claudeCode.newLook
```